**I inherited an MCP tunnel in claude.ai from a colleague who set it up a while ago. How can I tell whether it's from the research preview?**

Open the tunnel's page in claude.ai and look for any one of three signs:

- The page carries a **Beta** badge.
- The page shows **Beta token**.
- The page lacks a **Connect tokens** section.

Any of these identifies a research preview tunnel. If yours matches, read the procedure for upgrading from research preview before you start on the Claude Enterprise MCP tunnel stack configuration, because these earlier tunnels have their own upgrade path.